**Q: "MCP" versus "MCP connector": same thing, longer name?**

They are different. MCP, the Model Context Protocol, is an open protocol that standardizes how applications provide context to large language models. The MCP connector is a feature of the Claude API for working with that protocol: it lets API users connect to MCP servers directly from the Messages API, so they do not have to build an MCP client. Through it you can integrate MCP-compatible tools and services, and it supports features such as tool calling. Keep in mind that the MCP connector is available in beta.